**When I have Claude reorder my search results, I make it write out each chosen chunk in full so I get the text back. That's necessary, isn't it?**

It isn't, and it costs you time. If Claude has to return the complete text of each relevant document, you wait while it copies large amounts of text that you already have. The key optimization for re-ranking, the step where Claude reorders results from a search, is to use IDs. Assign every text chunk a unique ID ahead of time, include those IDs with the documents in the prompt, and ask Claude to return only the IDs in the preferred order. Re-ranking becomes much faster, and you still get the reordered results you need.